`agent_id` is the path parameter of Get Agent (Amazon Bedrock), the beta Claude API endpoint that retrieves a Managed Agents agent on Amazon Bedrock. Its type is string, and it holds the unique identifier of the agent to retrieve. Because it is a path parameter, it is written into the URL as the final segment:

```
GET /anthropic/v1/agents/{agent_id}
```